The growth-pulse skill in Anthropic's Small Business plugin ends each growth report, called a pulse, with exactly three actions. Every action states what to do, specific enough to start today; why, meaning the number from the pulse that justifies it; and what it's worth, the rough size of the opportunity or risk. Claude ranks them by size of impact, not by ease. If nothing honestly needs to change, Claude says so, because manufacturing three actions every week trains the owner to ignore them.